A nightly job that lists an organization's connectors through Anthropic's Admin API can stop working even though nobody touched its key. One cause to check is whether someone disabled the Compliance API. Reads of plugins, connectors, and connector requests are unavailable for as long as it stays off, and they become possible again when it is re-enabled. The scope involved is `read:compliance_org_data`, which keys can't use for those Admin API reads while the Compliance API is off.